A dental practice shares its name with several other businesses, and its town shares a name with a town elsewhere. The office administrator, who is posting a receptionist job, worries about picking the wrong match and about knowing afterward whether the ad has appeared.

LinkedIn Hiring Pro, a plugin in the Claude marketplace that helps eligible LinkedIn members draft and post one free job, covers these points through its connector. The connector can resolve ambiguous company and location matches, which is the case when a name could refer to more than one company or place. It can complete work-email verification when that verification is required. It can also show whether the job is live or under review, so the administrator can see which of the two states the receptionist job is in.